sec-default, Claude Code's built-in security mod for organizations, decides from two inputs. A subject's provenance comes from the event's pinned `e.provider`, and policy comes from this read, where one read serves a burst of tool calls:

```ts
$.settings.read({ source: "policy" })
```

Both inputs fail closed, so an unreadable policy counts as a policy in force. The module itself is `hooks/register.ts`, and the code under `hooks/policy/` reads the managed settings that it decides by.